Deleting a file from your Enterprise Frontier Safeguards (beta) bucket on Amazon S3 doesn't make it vanish right away. Like an expired or replaced file, it lingers as an earlier version; immediate removal means deleting every version. A summary lingers for 3 days at most. Otherwise the wait equals the configured expiry period for Safety Case files and team responses a second time, so another 2,555 days at the default. That period is `ReviewExpiryDays` in the CloudFormation template and `review_expiry_days` in Terraform.